"Which thing did this event act on: the admin, the company or the setting?" A cinema chain's developer faces that question while converting an Anthropic record in which an admin vouched for a security control.

The record is an `org_security_control_attestation_updated` activity from the Compliance API. Anthropic maps it to the Entity Management class (3004) of the Open Cybersecurity Schema Framework (OCSF) 1.6.0, whose events report an operation on a managed entity. Here that entity is the organization's attestation for a security control, meaning a person's statement about the control. Two constants describe it: `entity.type_id` is `99` (Other) and `entity.type` is `Security control attestation`. The activity's `control` field identifies it and is copied unchanged into `entity.uid`:

```json
"entity": {
  "type_id": 99,
  "type": "Security control attestation",
  "uid": "mdm_chat_required_organization"
}
```